# Briefing for reviewers: what to expect from a model-update run

The agents in Anthropic's anthropics/financial-services repository draft analyst work product for review by a qualified professional. According to the repository's README, they do not make investment recommendations, and every output is staged for human sign-off. This briefing lists what the model-update skill, in the earnings-reviewer plugin, tells Claude to deliver and check.

**Deliverables.** A reviewer should expect an estimate change summary in markdown or Word and an updated price target derivation. An updated Excel model comes with them only when the user has supplied the existing model.

**Content of the summary.** The Summary & Action step calls for one paragraph on what changed, why it changed and what it means for the stock, with a judgment on whether the event is thesis-changing or noise. The step also addresses whether to maintain or change the rating, gives the new price target with its methodology if the target changed, and states upside or downside to the current price.

**Checks the skill requires.**
- Estimates are always reconciled to the company's reported figures before anything is projected forward.
- Non-recurring items are noted, and the estimates are identified as GAAP or adjusted.
- Consensus is checked after the update, to show how the revised estimates compare to the Street.
- When the quarter was noisy, signal is separated from noise in the estimate changes.
- Estimate revision history is tracked, because in the skill's words "it shows your analytical progression".